The nda-review skill in Anthropic's commercial-legal plugin carries a jurisdiction assumption: its triage applies the governing-law and restrictive-covenant positions recorded in `~/.claude/plugins/config/claude-for-legal/commercial-legal/CLAUDE.md`. The skill notes that legal rules on the enforceability of non-competes, non-solicits, fee-shifting and choice of law vary materially by jurisdiction. If an NDA involves a jurisdiction outside the team's configured posture, Claude is told to flag this in the output and to note that the triage may not transfer as written.